Instructions and Skills serve different purposes in Claude Cowork. Instructions act as background rules that Claude follows on every task, whatever the user is working on. A Skill, by contrast, is an instruction file for one specific kind of task; it loads only when relevant and can be shared with teammates. The dividing line is that general rules go in Instructions and a repeatable process goes in a Skill.